**What principal goes in the IAM grant on my Cloud KMS key so that Claude can use it?**

The principal is Anthropic's service account. When you set up customer-managed encryption keys (CMEK) for Claude with Google Cloud KMS, grant access on the key to this address:

```text
anthropic-cmek-client-us@gcp-anthropic-cmek-clients.iam.gserviceaccount.com
```

In the Google Cloud console, it goes in the **New principals** field of the **Grant access** dialog. In the gcloud CLI, it is the `--member` value, written with `serviceAccount:` in front.

Use this address and no other. Never substitute one that arrives by email or chat, and compare what you've entered against the address above before you save the grant.